Where can a developer find out how running results and the `wait` tool relate to data retention on the Claude Messages API? Both are parts of async tools, which let Claude continue with other work while a tool that takes minutes is still in progress. The API and data retention docs page has a feature eligibility table, and that table is the place to check the Zero Data Retention status of async tools.